SEP-985, the Model Context Protocol (MCP) proposal created 2025-07-16, defined a fallback for 401 responses that give no metadata pointer. If the WWW-Authenticate header is absent, or present without `resource_metadata`, the client requests the well-known path from the MCP server:

```
GET /.well-known/oauth-protected-resource
```

Should no metadata be found there, the client either aborts or uses pre-configured values. Because SEP-985 is Final and kept for history, the current MCP specification decides the authoritative behavior.